Signature requests, documents and templates are the three things that one e-signature connector for Claude says it works with. Its listing in the Claude marketplace states that it "can create, send, track, and manage" all three, with an AI assistant directing the work from natural-language instructions. The connector making this claim is the Zoho Sign MCP connector, listed under the name Zoho Sign.